For Microsoft Foundry (hosted on Azure), just five models are listed with Messages API classifier refusals: Claude Opus 5.5, Claude Opus 5, Claude Sonnet 5.6, Claude Sonnet 5.5 and Claude Haiku 5.5. The status is Available. Such a refusal sets `stop_reason` to `refusal` when a safety classifier declines a request. Microsoft Foundry (hosted on Anthropic) lists seven more models, namely Claude Opus 5.6, three Claude Fable versions and three Claude Mythos versions, and none of those seven is on the Azure-hosted list.